# Review notes on a Claude connector authentication runbook

A teammate drafted these runbook lines for the company's Claude connector directory listings:

```text
1. To switch to Anthropic-held credentials, email mcp-review@anthropic.com
   with the client ID and secret.
2. If the portal won't save the secret, resubmit as an unpublished listing.
3. For custom_connection, turn it on in the portal and link our home page.
```

**Line 1 has the wrong address and the wrong contents.** Moving a published listing from another sign-in method to Anthropic-held client credentials goes through `directory@anthropic.com`. The email carries the listing's name and its exact server URLs, and the secret stays out of it. Save the change after Anthropic confirms.

**Line 2 doesn't avoid the check.** When Anthropic already holds an OAuth client for any of the listing's URLs, a published listing can't save a client secret or request header values until Anthropic removes its client or checks the listing again. An unpublished listing does accept the values, but it can't go live until Anthropic checks it. Either way, write to `directory@anthropic.com` with the name and exact URLs, again without the secret.

**Line 3 misses the request and the required content.** The `custom_connection` type, in which each customer enters their own OAuth client when connecting, is requested by emailing `mcp-review@anthropic.com`. State which fields you need, whether each is required, and the page each should link to. The form links to pages you supply: one showing where customers find their server URL and one on getting credentials. The credentials page has to explain creating an OAuth client for Claude in our product and registering the redirect URI `https://claude.ai/api/mcp/auth_callback`.